An object like the one below comes back when a new Workload Identity Federation service account is made through the Claude Admin API. It carries the `svac_...` ID, the name and role that were sent, a `created_at` value and the type `service_account`, among other fields.

```json
{
  "id": "svac_...",
  "name": "inference-worker",
  "organization_role": "developer",
  "created_at": "...",
  "type": "service_account",
  "...": "..."
}
```

The Python SDK call that produces it is `client.organization.service_accounts.create(name="inference-worker", organization_role="developer")`, made with an OAuth token that carries the `org:admin` scope.